Warehouse staff at a grocery chain will be told that AI helps build their shift schedules. The employment lawyer wants wording they can understand, wants it to sound like the rest of the AI policy, and needs to know where it goes.

The policy-monitor skill in the AI Governance plugin (`ai-governance-legal`, from anthropics/claude-for-legal) sets drafting standards for each of these. It tells Claude to read the actual policy document and match its voice and style. Disclosure language is to be drafted so the affected party, whether employee or customer, can read it, and "not just legally accurate". The draft must always say which section to add to. If the right section doesn't exist, Claude is to suggest creating it and draft the header. The lawyer gets such language by describing the practice to `/ai-governance-legal:policy-monitor`, then reviews it before anything changes.